A nonprofit finance lead sees a request for custom charts at many clinics and asks why nobody hired developers for this years ago. The International Rescue Committee (IRC) has an answer from its own experience. Kristy Crabtree, its global lead of technology for programs, said that building and customizing an HTML dashboard the traditional way "would have required engineers involved in the process." She added: "It would have been costly, and given the number of facilities that would need unique visualizations, we just wouldn't have gone down that road." In its Claude Enterprise pilot, the IRC used Claude to create the dashboard as a single HTML file. Claude let the team prototype and adapt the tool directly, at a scale that would otherwise have been out of reach.